**I'm new to all this. Beyond the install steps, what would I actually learn from "Ship Code Faster with Claude Code on Vertex AI"?**

Apart from setup, this on-demand webinar on Anthropic's claude.com site states three learning goals. First, it aims to explain Claude Code's core capabilities and show how they map to real development workflows. Second, it sets out to clarify feature availability between Claude Code and Vertex AI, part of Google Cloud, so that developers can "make architecture decisions without ambiguity." Third, it teaches best practices for building with Claude Code on Google Cloud. Live demonstrations of Claude Code handling real coding tasks end to end support these goals.